A contract-review app tracks how much room is left in each conversation by adding up input tokens. Its developer is about to let slow document conversions run in the background and asks whether that arithmetic still covers everything.

Background calls on the Claude Messages API use async tools, which require declaring the wait tool in `tools`. Claude calls this tool when it has nothing else to do or say until a result arrives. With the wait tool declared, the API might add a short paragraph to the system prompt. That paragraph doesn't count toward input tokens, but it uses some of the context window.

A tally built from input tokens therefore leaves the paragraph out, and the developer should keep a little headroom. The application doesn't write or parse the paragraph. The short text that the API adds to running and late results is different: it does count toward input tokens.